Priya leads a payments team and is setting up Claude to investigate alerts in her incident channel. She opens a long deploy troubleshooting file full of incident numbers like INC-142 and wonders whether her team must match it before going live.

It doesn't. The file is `skills/triage/references/deploy-rollout.md` in Anthropic's On-Call Kit (GitHub repository anthropics/oncall-kit, a reference implementation that is not maintained). It is a deep worked example of what a triage reference looks like after a quarter of incidents. Everything in it, including the INC numbers, is fictional content from the kit's webshop-CI universe, and teams are meant to replace it. Priya's own reference will start thinner, closer to the medium shape of the other references in that directory. It then grows by pull request as entries from `lessons.md` graduate into it.